**Q: Am I right that the OpenShell sandbox quickstart for Claude Managed Agents has only been run on Docker?**

Yes. The self-hosted sandbox demo in anthropics/claude-quickstarts (`managed-agents/self-hosted-sandboxes/openshell`) uses NVIDIA OpenShell's Docker driver, and it has only been run with that driver. The Docker driver runs each sandbox as a container on the same host as the OpenShell gateway, the local service that creates sandboxes and keeps their policies and logs. OpenShell also has Kubernetes and MicroVM drivers, but the demo needs changes before it can use either one.